**Reference card: the `cma-filesync` container**

**What it is.** On a self-hosted Claude Managed Agents deployment with Kubernetes sandboxes, `cma-filesync` is the image of an additional container that sits in each sandbox pod and copies files in and out. Attached files arrive read-only under `/mnt/session/uploads`, and files that the agent writes under `/mnt/session/outputs` become downloadable. It supports the Files API, which is in preview on self-hosted servers.

**Who needs it.** Kubernetes deployments that want copying. On Docker Compose, copying begins as soon as the Files API is turned on.

| Property | Value |
|---|---|
| Added to each pod's CPU limit | 0.5 CPU |
| Added to each pod's memory limit | 128 MiB |
| Dockerfile | `kubernetes/filesync/Dockerfile` |
| Switch | `sandbox.files.enabled` set to `true` in each environment's sandbox values file |
| Related setting | `sandbox.workspace.size`, large enough for a session's attached files, outputs and working directory |

**How it's produced.** You build and push it yourself. Change to the top directory of the archive for the release that is running, set `$REGISTRY`, `$TAG` and `$PLATFORM` the same way as for the deployment's other images, and run:

```bash
docker buildx build --platform "$PLATFORM" -f kubernetes/filesync/Dockerfile -t "$REGISTRY/cma-filesync:$TAG" --push .
```

**Precondition.** Before copying is enabled, every sandbox image must be built with the scripts and `ant` version in the release's archive, or new sandbox pods can't run sessions.

**Lifecycle.** One build isn't enough. After copying is on, each upgrade calls for a new build from the new release's archive, since sandbox pods are unable to start without this image.